Floating panels are ruled out for an MCP App shown in Claude's full screen mode, the immersive display mode for complex interactions. An MCP App is an interactive interface that appears within Claude's conversational flow. When such an app has extra detail to reveal in full screen, it should use one of three patterns instead: collapsible sidebars, tabs, or pagination.